# Migration guide: replacing thinking summaries with thinking titles (Python)

Suppose a study-helper app on the Claude Messages API currently shows a summary of Claude's reasoning, and the team wants a one-line status instead. Thinking titles, a beta feature, provide that: brief lines that name what Claude is working on while it thinks.

**Step 1: accept the trade.** Titles fill the place that the summary held in each thinking block. One request can't return both, so the summary panel has nothing to show once the switch is made.

**Step 2: change the request.** Three things must be true together. The request streams, `thinking.display` is `"titles"`, and the `thinking-display-titles-2026-12-01` beta is sent. With the Python SDK:

```python
import anthropic

client = anthropic.Anthropic()

with client.beta.messages.stream(
    model="claude-opus-5-6",
    max_tokens=16000,
    betas=["thinking-display-titles-2026-12-01"],
    thinking={"type": "adaptive", "display": "titles"},
    messages=[{"role": "user", "content": "Build a four-week calculus review schedule."}],
) as stream:
    for event in stream:
        match event.type:
            case "thinking":
                print(event.thinking, end="", flush=True)
            case "text":
                print(event.text, end="", flush=True)
```

The loop prints titles from `"thinking"` events and the answer from `"text"` events.

**Step 3: find the non-streaming code paths.** When a request can't get titles, as happens when it doesn't stream, the API handles `"titles"` as though it were `"omitted"`. A shared `thinking` setting copied into a non-streaming call therefore yields no titles there.

**Step 4: leave conversation history alone.** A block that holds titles is an ordinary `thinking` block. Return it to the API exactly as it arrived, following the same rules for sending thinking blocks back that applied before the migration.